Holding an agent's search or page fetch until it has been approved is a different need from limiting which domains the agent reads. On a self-hosted Claude Managed Agents server, the domain settings under `web_tools` address the second need. For the first, where `web_search` or `web_fetch` should run only after approval is given, the Claude Managed Agents feature to use is permission policies.